**How to steer a long Claude Code session with less cache rebuilding**

Claude Code's prompt cache reuses the unchanged start of each request, known as the prefix. Returning to a prefix that is already cached avoids the work of building a new one.

1. **Abandon a wrong path with `/rewind`.** Rewinding to an earlier turn truncates the conversation back to a cached prefix. Compaction, which replaces the history with a summary, has to build a new prefix.

2. **Back out of a plugin trial by disabling the plugin.** If you enabled it earlier in this session, Claude Code puts the request back in its previous shape. The next request then reads the older cache entry, as long as that prefix hasn't passed its cache lifetime.

3. **Pick the moment for compaction.** When the earlier context is no longer needed, run `/compact` at a natural break such as the gap between two tasks. Otherwise auto-compaction may add its overhead in the middle of a task.

4. **Decide whether idle compaction should run.** Claude Code can compact a long conversation that sits idle while on the one-hour cache TTL (time to live). To switch this off, set `idleCompaction` to `false`. The setting requires Claude Code v2.1.290 or later.

5. **Check the destination's plugins before `/cd`.** On v2.1.246 or later, moving the session with `/cd` applies the plugins that the new directory's settings enable, leaving out any that need an install. `/reload-plugins` pauses with a warning when a reload would trigger a full re-read of the conversation, but `/cd` shows no such warning, because the plugin change is part of the move.